# Exercises: reading Managed Agents event logs

Each exercise shows something observed in a Claude Managed Agents session (beta, header `managed-agents-2026-04-01`). Work out what it means before reading the solution.

**1. A `session.status_idle` event arrives. Is the task complete?**
Not necessarily. The agent has stopped and awaits input, and `stop_reason.type` says why. The possible values are `end_turn`, `requires_action`, and `budget_reached`.

**2. The client sent a `user.custom_tool_result` right after an allowed `agent.custom_tool_use`. An idle event with `requires_action` then lists that call in `stop_reason.event_ids`. The session has no async tools (which let an agent continue while a call waits). Was the result too early?**
No. An allowed call can be answered as soon as its event arrives. Without async tools, the session emits the idle event for the call regardless, and the client can ignore it.

**3. After a reconnect, a call approved earlier shows `evaluated_permission` as `ask`. Was the approval lost?**
That field cannot tell you, because approval leaves it unchanged. Look for your `user.tool_confirmation` in the session's events before sending a new one.

**4. A Go client sees `ProcessedAt` equal to `time.Time{}` on a `user.message` it sent, while its `user.tool_result` has a timestamp. Why?**
The message is queued behind earlier events. The empty value is `null`, or `None` in Python and Rust, `nil` in Ruby, and `Optional.empty()` in Java, where the field is `processedAt`. `user.tool_result`, `user.custom_tool_result`, and `user.define_outcome` are processed on receipt and echoed back already stamped.

**5. The budget paused two workflow runs and an interrupt paused a third. The budget is removed. How many `workflow_run.status_running` events follow?**
Two, one for each budget-paused run. The interrupted run stays paused.